A five-person analytics team at a furniture retailer wants to try Claude on their laptops next week, using the Claude models already deployed in the company's Microsoft Foundry resource. Their administrator, Priya, has no time to visit each machine or register an application in Microsoft Entra ID.

Claude Desktop on 3P, the desktop app configured to use a third-party inference provider, has an API-key approach that fits a proof of concept or a single team. It requires no per-device preparation. Priya places the Foundry resource's API key in the managed configuration under the key `inferenceFoundryApiKey`.

The trade-off is identity. The key is a long-lived shared secret distributed in the managed profile, so users have no per-user identity. For a broad rollout where each person signs in as themselves, in-app Entra ID sign-in is the approach to use.